# Decision guide: which part of Managed Agents handles your task?

Claude Managed Agents (beta) spreads its work over a CLI and several SDK resources. Start from what you want to do. Method names are for Python and TypeScript, under `client.beta`.

**You want to define an agent or an environment.** Most users should write the definition as a file, keep it in version control, and sync it with `ant apply`. The SDK's `agents.create` and `environments.create` methods also exist, and they drive the same endpoints that the CLI does.

**You want to send something into a session.** Use `sessions.events.send`. The same resource lets you page through events with `list` or follow them with `stream`.

**You want to observe a single thread of a session.** Use `sessions.threads.events.list` or `sessions.threads.events.stream`. Don't plan to write at this level, because thread events have no `send`. Go programs stream the two levels with `Sessions.Events.StreamEvents` and `Sessions.Threads.Events.StreamEvents`.

**You want to stop a deployment for now.** Call `deployments.pause`, and later `deployments.unpause`. The other deployment methods are `create`, `update`, `archive` and `run`.

**You want to look at a deployment's runs.** Switch resources. Runs are not methods of `deployments`; they live in `deployment_runs` (written `deploymentRuns` in TypeScript).

**You host the environment yourself.** The Environment Work resource, `environments.work`, is for self-hosted environments. It provides `poller`, `stats` and `stop`. It is separate from the methods that manage the environment record itself: `environments.create`, `retrieve`, `update`, `list`, `delete` and `archive`.